Structured outputs and strict tools on Claude Opus 5.6 and Claude Sonnet 5.6 can stop with `schema_enforcement_failed`, so Claude API code that uses either feature with these two models should be ready for that outcome. The same two models also change the timing of `display: "summarized"`, the thinking setting that returns a summary of the model's thinking: the summary text is delivered only when the thinking block ends.